Halfway through a team learning session, a QA engineer's practice agent refuses to start. She is unsure whether her Python is too old, whether she pasted her key into the wrong place, or whether the install failed, and she begins testing each guess by hand.

The Agent SDK Workshop (anthropics/agent-sdk-workshop), a hands-on course for the Claude Agent SDK for Python, covers all three guesses with one command:

```bash
./workshop check
```

It verifies the Python version (3.10 or later is required), the Anthropic API key and the SDK. Participants are meant to run it before starting, and it is also the first step when something breaks, because it catches most setup issues. It does not catch all of them, so if her problem remains she turns next to the workshop's troubleshooting guide and then its FAQ. On Windows the command is `python workshop check`.